**`claude plugin validate` and the `bin/` folder**

`claude plugin validate` gained a new warning in Claude Code 2.1.336. It appears for a plugin that has files in its `bin/` folder, because claude.ai refuses such a plugin. The ordinary run reports a warning, while the `--strict` flag now makes validation fail for that plugin:

```bash
claude plugin validate --strict
```